**`models[]` and `products[]` on Get Token Usage By Dimension**

`models[]` and `products[]` are optional filters of the Claude API's beta endpoint `GET /v1/organizations/analytics/usage`. The first chooses which models the token usage report includes, and the second chooses which product surfaces it includes. Each array takes up to 100 items. Left out, they default to all models and all products. Adding `group_by[]=model` breaks the usage out into per-model values.

```
GET /v1/organizations/analytics/usage?starting_at=2026-03-01T00:00:00Z&models[]=<model>&models[]=<another model>&group_by[]=model
```